Covered Models, the Claude models that require data retention, can be used only with data retention while your Enterprise Frontier Safeguards (beta) application is under review, unless your organization already has an exemption. An organization with Legacy zero data retention (Legacy ZDR) can turn on 30-day retention for a workspace, where Anthropic retains prompts and responses. Approval doesn't reset that choice. It stays on until you change it on the Console's Data retention page at https://platform.claude.com/data-controls/retention.